**Retry, slow down or check the network: Zoom Meeting SDK connection errors**

Retrying later is the advice for two Zoom Meeting SDK server problems: no response within 30 seconds, which is code 5003, and a server that is too busy, which is code 103008. Reducing request frequency addresses too many pending requests, code 103037. Checking the network connection is the step for a data connection that could not be created (code 5), and checking the network adaptor is the step for a DNS resolve failure (code 5004). The HTTP request configuration should be checked when the create meeting command failed to send, code 15. This advice is from the Zoom plugin's Windows guide in anthropics/knowledge-work-plugins, for v6.7.2.26830.